# Worked example: where `bytes` may go in version 1 of the Anthropic Python SDK

A script written for `0.x` makes one low-level request with a raw payload and one Messages API call with custom headers. `signature_bytes` holds a `bytes` value, and `omit` is the SDK's marker for leaving a header out.

```python
import httpx
from anthropic import omit

client.post("/v1/example", body=b"raw payload", cast_to=httpx.Response)
client.messages.create(
    ...,
    extra_headers={"X-Signature": signature_bytes, "X-Stainless-Timeout": omit},
)
```

**The payload.** The low-level methods `client.get`, `post`, `put`, `patch` and `delete` used to take `bytes` in `body=` and emit a deprecation warning. Version 1 always serialises `body=` as JSON, so a raw payload belongs in `content=`. That argument also takes an iterator, which is how a streaming upload is sent. The `cast_to` type comes from `httpx2`, the fork of `httpx` that version 1 is built on.

**The signature.** A `bytes` header value got through on `0.x` in spite of the type annotations forbidding it. Version 1 raises an error, so the value needs `.decode()`.

**The omitted header.** This entry needs no edit, but its effect is different. On `0.x` the request still included `x-stainless-timeout`. Version 1 matches header names without regard to case, so `"X-Stainless-Timeout": omit` does remove it.

The migrated script:

```python
import httpx2
from anthropic import omit

client.post("/v1/example", content=b"raw payload", cast_to=httpx2.Response)
client.messages.create(
    ...,
    extra_headers={"X-Signature": signature_bytes.decode(), "X-Stainless-Timeout": omit},
)
```

Raw bytes now have one destination in this script, `content=`.